Even a prompt that names two cities can be held to a single, mandatory tool call in the Claude Python SDK. Model choice comes first: Claude Opus 5 supports forced tool use, whereas models without it answer the `any` type with a 400 error. On `claude-opus-5`, the setting is `tool_choice` with type `any` and `disable_parallel_tool_use` set to `True`:

```python
client = Anthropic()

response = client.messages.create(
    model="claude-opus-5",
    max_tokens=1024,
    tools=[
        {
            "name": "get_weather",
            "description": "Get the current weather in a given location",
            "input_schema": {
                "type": "object",
                "properties": {
                    "location": {
                        "type": "string",
                        "description": "The city and state, e.g. San Francisco, CA",
                    }
                },
                "required": ["location"],
            },
        }
    ],
    tool_choice={"type": "any", "disable_parallel_tool_use": True},
    messages=[
        {
            "role": "user",
            "content": "What is the weather in San Francisco and New York?",
        }
    ],
)
print(response.content)
```